**I want substitution in headers and body. Does `"injection_location": null` ask for the default?**

It doesn't. On a Claude Managed Agents (beta) `environment_variable` vault credential, an explicit `null` for `injection_location` gets a 400 error telling you to "omit the field instead". A `null` for `header` or for `body` inside the object is rejected the same way.

The default comes from leaving the object out of the create request completely. The credential then has its placeholder replaced with the real secret in both request headers and the request body:

```json
{
  "type": "environment_variable",
  "secret_name": "NOTION_API_KEY",
  "secret_value": "ntn_your-secret-here",
  "networking": {"type": "limited", "allowed_hosts": ["api.notion.com"]}
}
```

Sending only part of the object is a different case: on create, a field missing from a supplied `injection_location` defaults to `false`.